**Ctrl+B in Claude Code 2.1.0**

Ctrl+B is the backgrounding shortcut in Claude Code, Anthropic's agentic coding tool for the terminal. Version 2.1.0 unified its behavior across bash commands and agents. From that release, pressing Ctrl+B sends all running foreground tasks to the background simultaneously, with both kinds of task covered by the one shortcut.